Mei-Ling is a front-end developer who knows exactly who should sign off on her project's pull requests but has no wish to learn a new YAML format. She has been pasting fragments together and second-guessing the indentation.

Claude Code can do the writing. Her target is the policy file for Claude Approvals, the GitHub pull request check that reports who still has to approve. At the Claude Code prompt in her repository, she types `/claude-approvals` followed by what she wants:

```
/claude-approvals ask for two people on each change and have Claude only comment
```

The command has Claude write a policy file or change an existing one, so she can return to it when the rules need adjusting. It requires Claude Code v2.1.331 or later and feature-flag fetching. The policy file belongs at `.claude/approvals.yml` in the repository's root.